**Values accepted by `skillOverrides`**

`skillOverrides` in Claude Code maps each skill name to one of four strings, where `/name` means the skill's slash command:

- `"on"`: Claude sees the skill and you can type `/name`.
- `"name-only"`: Claude sees the skill by name, without its description.
- `"user-invocable-only"`: Claude doesn't see the skill, but you can still type `/name`.
- `"off"`: Claude doesn't see the skill, and `/name` is hidden from autocomplete.

Skills from plugins installed from a marketplace aren't covered.

```json
{
  "skillOverrides": {
    "deploy": "user-invocable-only"
  }
}
```